**Decision guide: placing an async tool result after dropping a Claude response**

Applications using async tool calls on the Claude API sometimes leave a response out of `messages`, for instance because it was empty or because `max_tokens` truncated it partway through a tool call. The last `user` message then remains the end of the conversation, and any new result has to go into it. A message holds at most one result per call, so the right move depends on what is already there for that call.

Two terms matter. A first running result is the initial `running` result for a call, and output does not belong in it. A progress update is a later `running` result that carries output.

**The message has nothing for the call.** Add the new result, whether it is running or final.

**It has the first running result, and the new result is final.** Swap the block for the new result alone, and keep the job ID or other identifier in it. Merging both texts is valid for the API, but leftover wording that the work is still running can lead Claude to call the `wait` tool without reporting the outcome.

**It has the first running result, and the new result is running.** Change nothing and hold the output. It can go in the final result. To deliver it earlier, resend the request and send the output as a late result after Claude responds.

**It has a progress update.** Write one block with the output of both results and the new result's `status`. Dropping the old text loses the update's output. Phrases like "so far" may remain, because the API tells Claude the `status` of a late result.

In every case, other blocks in the message stay untouched. That includes the answer to a wait call, which records how that wait ended.